**Q: After upgrading Anthropic Sandbox Runtime on Windows, my app sat for minutes before the session started. Is it hung, and can I show users anything meanwhile?**

It may be refreshing the profile grant, the read access sandboxed commands have to per-user tool directories. In srt's Windows support (alpha), `initialize()` re-runs that grant by itself when a release narrows the readable list, and on a large profile this can take minutes, once. It gets the same 30 minutes as the install. A longer run rejects with `srt_win_timeout`, and no session starts. The next start skips trees already finished, although a single tree is walked again from its top. For feedback, set `onWindowsProfileGrantProgress` in the options of `initialize()`, which reports progress so you can explain the wait.